Connector-backed artifacts are Claude Code pages on claude.ai that call MCP connectors for current data. Such a page fetches data when it loads, and it can refresh on an interval or when a viewer uses a refresh control on the page. Responses are cached in the viewer's browser. A reopened page therefore renders from the cached responses immediately and then updates with fresh results. Connector calls require Claude Code v2.1.209 or later and a Pro, Max, Ultra, Team, or Enterprise plan.